`budget_tokens` is the field of manual extended thinking in the Claude API (`thinking: {"type": "enabled", "budget_tokens": N}`) that sets a target for thinking tokens. It must be less than `max_tokens` unless the request uses interleaved thinking, which is thinking between tool calls. With interleaved thinking, `budget_tokens` may exceed `max_tokens`, because the budget then covers every thinking block within one assistant turn, meaning a whole tool-use loop.